Claude Science is enabled differently depending on the organization's plan. On a Team plan, an admin turns it on under admin settings → capabilities. On an Enterprise plan there are three steps: the admin creates or edits a role that includes the Claude Science permission, assigns that role to the pilot group, and then enables the capability. The Enterprise sequence scopes access to the pilot from day one rather than opening it org-wide.